# Decision guide: bash or a dedicated tool for a Claude API agent?

The harness is the application code that receives and handles the tool calls Claude emits. A bash tool lets Claude run shell commands through that harness, and a dedicated tool represents a single action with its own typed arguments. Begin with bash, since it gives the agent breadth, and then put each action through these questions.

**Does the action need a gate?** Reversibility is a useful test. External API calls, sent messages and deleted data are hard to reverse, so they can be held behind user confirmation. Gating a `send_email` tool is easy. Gating `bash -c "curl -X POST ..."` is not.

**Must a write be refused when the file has changed?** A dedicated `edit` tool can reject a write if the file was modified since Claude last read it. This is called a staleness check, and bash can't enforce it.

**Would a custom interface help?** Claude Code makes question-asking a tool so that a question can appear as a modal, offer options, and block the agent loop until it is answered.

**Should calls run in parallel?** Read-only tools such as `glob` and `grep` can be marked parallel-safe. Sent through bash, a safe `grep` and an unsafe `git push` can't be told apart by the harness, which therefore has to serialize them.

A yes to any of these questions points toward promoting the action to a dedicated tool, and so does a need to audit it.